Turning automatic deletion of inactive Claude Tag sessions on, adjusting it, or switching it off all finish with the same two clicks: **Apply changes**, followed by **Confirm changes**. Before those clicks, picking **Days** in the unit menu and typing a number begins deletion, typing a different number alters the period, and picking **Off** ends it. These edits are made on the Enterprise plan at **Organization settings > Data and privacy** (https://claude.ai/admin-settings/data-privacy-controls), under **Data retention**, in the row labeled **Retention period for Claude Tag sessions**.